**`ValueError(f"Unknown tool: {name}")` in a Claude calendar agent**

This exception closes the `run_tool` dispatcher, an application-written Python function in an example Claude API calendar agent with error handling. It fires when `name` matches neither `create_calendar_event` nor `list_calendar_events`. The agent's loop catches it and returns the text to Claude in a `tool_result` with `is_error` set, exactly as it treats other tool failures.

```python
def run_tool(name, tool_input):
    if name == "create_calendar_event":
        ...
    if name == "list_calendar_events":
        ...
    raise ValueError(f"Unknown tool: {name}")
```